**Am I right that MCP, Claude Code and the Claude Agent SDK were the developments Anthropic pointed to as background in its piece on Agent Skills?**

Yes, those were the three. Anthropic's article on Agent Skills, dated January 22, 2026, said a lot had changed since late 2024 and named each of them. MCP, whose servers connect an agent to external tools and data, had become the standard for agent connectivity, with rapid adoption from industry leaders and the developer community. Claude Code had launched as a general-purpose coding agent. Anthropic had also launched the Claude Agent SDK, which the article said "now provides a production-ready agent out of the box."